`skills/triage/references/deploy-rollout.md` is a triage reference in Anthropic's On-Call Kit, published in the GitHub repository anthropics/oncall-kit. The kit puts Claude in a team's incident channel, and this file guides investigation of deploy and rollout problems. It contains a long worked investigation, written journal style, of a fictional incident numbered INC-142 and titled "deploy-status webhook went dark." The file keeps the story because the shape of the investigation recurs even when the specifics don't.